**I assume Rogo's BigFinance Bench is graded like most tests: final answer right or wrong?**

No, the grading goes well beyond the final answer. Each task in BigFinance Bench, Rogo's benchmark of open-ended finance research tasks, has an average of 17 weighted criteria. They assess the quality of the underlying research, the application of financial concepts, and the rigor of the analysis, rather than simply the accuracy of the final answer. Across the whole benchmark, Rogo developed 15,656 individual grading criteria. These were authored by 52 finance professionals and independently audited by 12 senior reviewers, according to Anthropic's article "How to evaluate new models."